A learner who finishes with an interactive scatter in a Claude.ai chat may want a picture of it in their study notes, or may want to come back and drag the points again another time. Hovering over the visual that Claude built brings up an option for each purpose. For notes, the choice is copy as image. To keep the canvas interactive for later use, the choice is Save as Artifact.